A real-estate listing assistant uses Claude Opus 5.5 through Microsoft Foundry, and the developer wants faster replies for staff writing descriptions between showings. The server runs self-hosted Claude Managed Agents with `inference.provider` set to `foundry`.

On this provider, fast mode comes as its own model, priced above the standard rate, with every request running in fast mode. Setup takes three steps.

1. Deploy the `claude-opus-5-5-fast` model in Microsoft Foundry, using exactly that name.
2. Add the model's ID to the server's YAML settings file, then apply the change:

```yaml
models:
  settings:
    claude-opus-5-5-fast: {}
```

3. Change each agent's model to `claude-opus-5-5-fast`, and leave out the `speed` field (`Speed` in C# and Go).

The standard `claude-opus-5-5` entry should not get `fast_supported`, since that makes every turn fail for agents requesting fast mode.